**Q: I've been putting off evaluating our Claude application because I assume it means reorganizing the repo and converting all our test data to some standard format. How big is that migration?**

There is no migration. An eval for a Claude-powered application doesn't require an eval framework, a restructured repository, or inputs expressed in a particular schema. It needs three things: input examples, a way to run the app against each one, and a way to grade each output. The runner is usually a plain Python script, though a CLI, a pytest suite, or whatever suits your stack works too. Look at how the codebase is already organized and fit the eval to it. The codebase shouldn't be reshaped to suit the eval.